**`WebFetchOutput` in the TypeScript Agent SDK**

`WebFetchOutput` is the result type of the `WebFetch` tool in the TypeScript Agent SDK. The fetched content is in `result`. HTTP status and metadata are in `code`, `codeText`, `bytes`, `durationMs` and `url`. The one optional member, `artifactRead`, is a record that Claude Code keeps for itself when Claude fetches an artifact the session can publish to.

```typescript
type WebFetchOutput = {
  bytes: number;
  code: number;
  codeText: string;
  result: string;
  durationMs: number;
  url: string;
  artifactRead?: {
    slug: string;
    ver?: string;
    seeded?: false;
  };
};
```